**Q: When an identity provider connection is edited in Claude, does the Compliance API say what changed, or do I have to compare snapshots myself?**

It names the setting. The Claude Compliance API feed (`GET /v1/compliance/activities`) records a change to an identity provider connection's settings as an `org_idp_connection_updated` activity, and the `action` field says which setting was changed. It takes one of four values:

- `"renamed"`
- `"shown_at_sign_in_changed"`
- `"sso_restricted_to_scim_directory_members_changed"`
- `"unspecified"`

The activity also carries `idp_connection_id`, the ID of the changed connection (for example "idpc_01Ab..."), and `display_name`. That display name is the name after the change, so on a `"renamed"` activity it is the new name. Include `"unspecified"` among the cases that your code handles.